Mei-Ling is rebuilding single sign-on for a university research consortium after someone deleted the old connection to Claude. The rules that gave each staff group its role vanished with it, and her only copy is a half-finished spreadsheet.

Claude's Compliance API keeps a better record. On GET `/v1/compliance/activities`, the `org_idp_connection_deleted` activity has an optional `role_mappings_removed` array, listing the group-to-role mappings removed with the identity provider connection. Each entry has `idp_group_name` (the identity provider group the mapping matched), `role` (the role its members were given) and `organization_uuid` (the organization the mapping belonged to). `organization_uuid` is not set on events recorded before that field existed.

With `activity` as the parsed JSON record, her Python prints the list to recreate:

```python
for m in activity.get("role_mappings_removed") or []:
    print(m["idp_group_name"], m["role"], m.get("organization_uuid"))
```